**Q: My app schedules Zoom meetings through the API, and I'd love to follow what happens to them afterward. Which pattern does the Zoom plugin suggest for that?**

That matches the REST API → Webhooks skill chain in the webhooks subscriptions reference of the Zoom plugin, found at `partner-built/zoom-plugin` in Anthropic's knowledge-work-plugins repository. A skill chain is the plugin's term for pairing REST API calls with webhooks. In this one, you create a meeting and subscribe to events, and the stated use case is tracking the meeting lifecycle. The REST API handles the creation, while webhook events such as `meeting.started` and `meeting.ended` notify your endpoint as the meeting progresses.